**Q: I hardcoded an `Authorization` header for a remote MCP server in Claude Code, and now tool calls get refused. Is there a sign-in menu that fixes this?**

The fix for this case is in the configuration. When a remote MCP server has a static `Authorization` header in its config and rejects it on a tool call, Claude Code shows:

```text
MCP server "<name>" rejected the Authorization header in its config (update it, then run /mcp to reconnect)
```

Change the header value in the place where the server is configured, then reconnect the server from `/mcp`. If you're in a Cowork session on your machine in the Claude Desktop app, where `/mcp` isn't available, update the header and start a new task or chat.